**What should my refund tool return when nobody has approved yet?**

*Python, Claude Platform, async tool calls.*

Return `status: "failed"` and pay nothing. Accept only the refund's ID and test it against a store that only your approval system fills:

```python
approved_refunds: set[str] = set()  # filled only by your approval system


def issue_refund(refund_id: str) -> dict[str, str]:
    if refund_id not in approved_refunds:
        return {
            "status": "failed",
            "content": f"Refund {refund_id} has no approval on record. Nothing was paid.",
        }
    # Payment code goes here. Pay each refund only once.
    # Take the amount and the payee from your own record.
    return {"status": "completed", "content": f"Refund {refund_id} is paid."}
```

Nothing in the conversation can write to `approved_refunds`. With an approval present, pay once, using the amount and payee from your own record. Your agent loop then places the returned `status` and `content` in the call's `tool_result` block.